**Glossary of terms used with Claude fast mode**

**Fast mode.** The same Claude model run with a faster inference configuration, giving up to 2.5x higher output tokens per second at premium pricing. Intelligence and capabilities do not change.

**Available.** The status held by fast mode on Claude Fable 5.2, Claude Mythos 5.2, Claude Opus 5.6 and Claude Opus 5.5, on the platforms and APIs that list each of them.

**Research preview.** The other status, which applies to a single model: Claude Opus 5. It covers the Messages API and Managed Agents on the Claude API. Claude Opus 5 has no fast mode listing on Claude Models on Google Cloud (Anthropic managed or Google managed) or on Microsoft Foundry.

**Beta header.** A request header that gives access to experimental features and new model capabilities ahead of their arrival in the standard API.

**`fast-mode-2026-02-01`.** The beta header for fast mode. Its requirement is narrow: it is listed for Messages API requests to Claude Opus 5 and for no other pairing of API and model.

**Zero data retention (ZDR).** A data handling arrangement for which fast mode is eligible. A fast request reaches the same Messages API endpoint as a standard one and is simply served by faster inference, so ZDR applies whichever speed is set.

**Covered Models.** The group of models to which restrictions on fast mode's ZDR eligibility apply. The eligibility should always be read together with this exception.

**HIPAA readiness.** The second data handling item recorded for fast mode, whose status is also eligible.

**Applicable endpoint.** The request that these two eligibility statements describe, namely `/v1/messages` with `speed: "fast"`.